A build engineer named Tomás wants the commands Claude Code runs in his team's repository to be fenced in, but the build has needs: it writes output to `/tmp/build`, downloads packages from npm, and calls hosts under example.com. The `sandbox` key in the team's `.claude/settings.json` turns on sandboxing for commands and lists those allowances in the same place:

```json
{
  "sandbox": {
    "enabled": true,
    "filesystem": {
      "allowWrite": ["/tmp/build"]
    },
    "network": {
      "allowedDomains": ["registry.npmjs.org", "*.example.com"]
    }
  }
}
```

`enabled` switches the sandbox on. `filesystem.allowWrite` makes the build directory writable, and `network.allowedDomains` pre-allows the npm registry and example.com. Tomás saves the file at the top of the repository and commits it. The paths and domains are example values to replace with the project's own.